**Provisioning Postgres for a gateway load test**

A deployment set up to load test a Claude apps gateway should get a separate, empty Postgres database rather than one already in use. If the database shows spending by even one developer, the gateway won't start while its provider-free testing mode is enabled. A startup refusal on a test gateway that points at a used database can therefore trace back to `load_test_mode` being on in `gateway.yaml`.